`dispatcher.retentionDays`, the idle cleanup limit for self-hosted Claude Managed Agents on Kubernetes, takes effect when you upgrade the sandbox chart. From the archive of the release that is running, run the command once per environment, substituting that environment's Helm release name, namespace, and sandbox values file:

```bash
helm upgrade cma kubernetes/chart --namespace cma -f cma-values.yaml --wait
```

When you are restoring the limit after a rollback, copy the session files you want first. Sessions already past the limit can have their `/workspace` files deleted within minutes.